Tomás runs the software for a small bicycle repair shop. His Python chatbot on Claude with Amazon Bedrock handles text fine, but customers keep describing broken parts in words because he hasn't figured out where a photo goes in a request.

A photo goes inside the user message. A message is built from parts, and an image is another type of message part alongside text. The rule is one image part for each image: one photo needs one image part, and three photos need three.

```python
add_user_message(messages, [
    {"image": {"format": "png", "source": {"bytes": image_bytes}}},
    {"text": "Which part of this bike looks damaged?"}
])
```

Here `image_bytes` holds the file's contents, and `add_user_message` is the helper function used in the Claude Academy course "Claude with Amazon Bedrock" to add a user message to `messages`.